Two past result files land on an auditor's desk. In the first, the baseline Claude API configuration passes about 95% of cases, so better configurations have almost no room to stand apart. In the second, every configuration sits near 0%, which is more often explained by a broken case or grader than by an unsolvable task. Neither spread is healthy, and Claude Platform's eval health checklist covers both patterns under one check, difficulty headroom.